**We're moving our Claude calls from Bedrock's `bedrock-runtime` endpoint to `bedrock-mantle`. Can the TypeScript code keep its `AnthropicBedrock` client?**

Switch the client when you switch the endpoint. In TypeScript, the Amazon Bedrock endpoint determines which Claude client to use. `AnthropicBedrock` goes with the `InvokeModel` API on the `bedrock-runtime` endpoint, which is where your code is today. The `bedrock-mantle` endpoint goes with `AnthropicBedrockMantle`. You don't need a different npm package for the move, because both clients come from the same one:

```bash
npm install @anthropic-ai/bedrock-sdk
```

If some services stay on `bedrock-runtime` with `InvokeModel` during the move, those services continue to use `AnthropicBedrock`.